**`anthropic-beta`: six platforms that read beta names from it**

`anthropic-beta` is the header that carries beta names, the identifiers of experimental Claude features, on these platforms:

- the Claude API
- Claude Platform on AWS
- Claude in Microsoft Foundry
- Claude Models on Google Cloud (Anthropic managed)
- Claude Models on Google Cloud (Google managed), which reads only one such header
- Claude in Amazon Bedrock, on `bedrock-mantle` endpoints

A given beta has one name wherever it is accepted, though not every platform accepts every beta. Amazon Bedrock's InvokeModel API is outside this list because it reads names from the request body.